A video captioning startup is moving part of its Kubernetes cluster from x86 machines to Arm-based Linux nodes. One developer fears that the containers connecting Claude to the startup's internal job queue will have to stay on a dedicated x86 pool.

For release 3.0.0 of MCP tunnels in Claude Enterprise, the images cover both kinds of machine. The proxy image `tunnel-gateway` (`v1.0.0`) and the tunnel client image `tunnel-client` (`v0.4.9`) are built for two platforms:

- `linux/amd64`
- `linux/arm64`

The existing x86 nodes correspond to `linux/amd64`, and the new Arm nodes are covered if they are `linux/arm64`. These are the only two platforms named for the release, so the developer should check that each target machine is one of them. That holds for a Kubernetes deployment with Helm and for a Linux host with Docker Compose.